**Q: In Ruby, I'd like to advance the tool loop one turn, slip in another question, then let it finish. Do I have to append the tool result myself?**

No. The beta tool runner in Anthropic's Ruby SDK, which executes the tools Claude calls, offers `next_message` for stepping one turn at a time. When it returns, that turn's assistant message and tool result are already in the history. Between turns, `feed_messages` adds follow-up messages and `runner.params.update(...)` edits request parameters in place. `GetWeather` below is your tool class:

```ruby
runner = client.beta.messages.tool_runner(
  model: Anthropic::Model::CLAUDE_OPUS_5_6,
  max_tokens: 1024,
  max_iterations: 10,
  tools: [GetWeather.new],
  messages: [{role: "user", content: "What's the weather in San Francisco?"}]
)

message = runner.next_message
runner.feed_messages({role: "user", content: "Also check Boston."})
runner.params.update(max_tokens: 2048)
runner.run_until_finished
```

Note that `feed_messages` accepts a splat of messages, not an array.